A short list of what didn't work is something Anthropic's data team recommends keeping for analytics-agent experiments, because negative results are cheap to record and stop the next person from re-running them. Its June 3, 2026 article shares two entries. Stacking more rounds of doc refinement past a certain point produced three consecutive net-negative iterations, with docs getting longer, not better. Swapping the adversarial reviewer (the step that challenges a proposed answer) to a cheaper model to cut latency lost most of the accuracy wins for no real speedup.